**Q: What changed for VS Code users in Claude Code 2.1.120?**

A: Two things changed in the VS Code extension. First, the `/usage` command was changed to open the native Account & Usage dialog; it previously returned the session cost as plain text. Second, voice dictation began respecting the `language` setting in `~/.claude/settings.json`, so the language configured in that Claude Code settings file applies when you dictate. If `/usage` in VS Code shows a dialog where you remember a line of text with the session cost, the 2.1.120 change is the reason.